**Research runs in project reports**

Research in claude.ai is not fully attributed to a project in the Usage and Cost Analytics API. When a report groups by project and project tag (beta, header `analytics-usage-cost-2026-08-24`), part of the cost of each Research run shows up in rows with no project ID. The messages of the chat itself are treated differently: they still count under the chat's project.